**Why an allowed simulator can still trigger prompts**

A URL can move data off a simulated device, `xcodebuild` executes a project's build scripts on the Mac, and Claude can launch any app it names, including ones other than the app being built. For those reasons, allowing a device doesn't cover opening a URL (a deep link or Safari page), building, or installing and launching. A check on a build that's already running raises no prompt. In Claude Code Desktop's iOS Simulator pane, a macOS public beta, the three actions follow the session's permission mode, except when strict sandbox mode blocks them.